**Python code that is refused for an over-long non-streaming call**

When the Anthropic Python SDK expects a non-streaming Claude API request to run past roughly 10 minutes, it raises an error. Streaming requests are exempt, so adding one argument clears the problem:

```python
stream = client.messages.create(
    max_tokens=1024,
    messages=[{"role": "user", "content": "Hello, Claude"}],
    model="claude-opus-5-6",
    stream=True,
)
```

Supplying a custom `timeout`, whether to `Anthropic(...)` or to `client.with_options(...)`, turns the check off too. The exception to look for in a traceback is Python's `ValueError`.